To check a Claude Console organization's IP allowlist from a script, a developer can call Admin API endpoints that are in beta. The credential that can read the allowlist this way is the one that also manages workspaces and Developer API keys for the organization it was created in: a Console Admin API key.